A 400 response to a tool result that you send in a Claude Managed Agents session with async tools can mean that the answer came too late. The call may have belonged to a thread whose own result the server had already accepted, at which point its scripts were ended and their calls closed. After the thread is archived, a late result can be rejected. This sequence applies to a workflow run's thread in the Managed Agents beta.